A Kubernetes operations agent on `claude-sonnet-5-6` gets its tools from an MCP server and reads dashboard snapshots by link. Its requests look identical from turn to turn, yet the Claude API reports `prefix_binding_mismatch` in `input_transformations`, the array returned with the `thinking-binding-controls-2026-08-01` beta header.

That reason means a thinking block failed the prefix check: what came before it isn't what it recorded. When `system`, `tools`, and `messages` show no difference, three suspects remain. The content behind an image or document URL may have changed. The MCP server's tool list may have changed. Or a thinking block may have been left out, moved, or put back.

If request logs weren't kept, send the request again with the header and this setting:

```json
{
  "thinking": {
    "type": "adaptive",
    "block_binding": {
      "prefix_mismatch_behavior": "error"
    }
  }
}
```

The resulting 400 error may include a sentence saying what differs. Read it when it's there, but don't match code on its wording, which can change.